**Parsing times in a Claude Tag credential response**

Code that reads the result of changing a Claude Tag Bundle credential should expect times as strings in UTC, such as `"2026-12-09T18:00:00Z"`, and should also be ready for a `null`. In the sample 200 response from the Claude API's beta Update Bundle Credential endpoint, that string is the value of both `created_at` and `updated_at`. The `null` is the value of `last_used_at`.